An IT administrator at a small firm wants to install a dozen skills for the team's agent, covering onboarding, ticket triage and backups. He worries that the agent will read every long instruction file on launch and fill its context before any work begins.

Agents that support Agent Skills avoid this through progressive disclosure, a way of managing context in stages. On startup, the agent loads just two things for each available skill: its `name` and its `description`. That is enough to judge when a skill might be relevant. Once a user's task matches one of those descriptions, the agent reads that skill's entire `SKILL.md` into context and follows the instructions inside. The administrator's detailed procedures can sit in each `SKILL.md` and are read when a matching request arrives, while all of the descriptions are present from the start.